It is Amara's first week at a logistics startup, and her onboarding checklist says to set up Claude's coding assistant on her laptop. She has downloaded and installed the Claude Desktop app, but she doesn't know what comes between a finished installation and asking Claude to look at the shipping service's code.

Only three actions remain. She launches Claude, signs in, and clicks the **Code** tab. That tab is Claude Code inside the Claude Desktop app, which also offers chat and Cowork, so picking the right tab matters. From the Code tab she can begin a session, meaning a conversation with its own chat history. She chooses an environment, a project folder, a model and a permission mode, types her task, and presses **Enter**.